**Sessions that fail seconds after they begin**

Dana supports a game studio's developers, whose Claude Code sessions fail within seconds, before any work happens. She wants to know what stops them so early.

The studio's runners use a self-hosted Agent Proxy. A runner that has the proxy's address tests the path ahead of every session: it spends up to 5 seconds trying to connect to the proxy and finish a TLS handshake. If it can't, the runner fails the session.

Dana can recognize this case by the message, which contains:

```text
reach the self-hosted agent proxy at
```

The message also gives the proxy's host and port and the reason. That reason tells her which checks to run: those for a connection failure, those for a certificate or TLS handshake failure, or those for CA or client certificate files that the runner couldn't use.